About 20 minutes is the expected duration of a trial run of the sarek pipeline, and aligned BAMs and variant calls are what it should leave behind. That estimate is given by the Bio-Research plugin from Anthropic, in the reference file of its nextflow-development skill. The trial selects release 3.7.1 with `-r`, uses `-profile test,docker`, and writes to `test_sarek`. In full, the nf-core/sarek test command reads:

```bash
nextflow run nf-core/sarek -r 3.7.1 -profile test,docker --outdir test_sarek
```